When a test fails, a Java quiz generator for driving schools dumps each message through the SDK's underscore-prefixed accessors. With v3 of the Claude Java SDK, the compiler says the message object has no such methods.

Version 3, which uses API version `2026-10-21`, turned `MessageParam` from a single class into a union of `UserMessageParam`, `AssistantMessageParam`, and `SystemMessageParam`. The methods `_role()`, `_content()`, and `_additionalProperties()` moved to those three classes. Get the class for the message's role first, with `asUser()`, `asAssistant()`, or `asSystem()`:

```java
// Before
message._content();

// After, for a user message
message.asUser()._content();
```

A dump routine that sees messages of every role can read `role()`, which didn't change, to decide which of the three to call. The plain `content()` method is still available when reading a message and returns a `MessageContentParam`, or an `Optional<BetaMessageContentParam>` in beta.